**Which `uses` value selects which Claude Security version**

A workflow picks the release of the Claude Security plugin's pull request scanner by the reference after the `@` in its `uses` line, and every `claude-security` step needs the value, not only the first one.

```yaml
uses: anthropics/claude-plugins-official/plugins/claude-security@0fbfda5a91f4adc311daca25acc99132f40f0b6e
```

The reference `0fbfda5a91f4adc311daca25acc99132f40f0b6e` runs version 0.13.1 of this Claude Code plugin in GitHub Actions.